After Claude Code mishandles a merge conflict, Ben wants to tell Anthropic about it. He starts copying chunks of the terminal into an email, then wonders whether there is a built-in route and what it would include.

The route is the `/feedback` command in Claude Code. Running it sends Anthropic a copy of the conversation history, and that copy includes code. The `/bug` and `/share` commands submit through the same path, so Ben should treat them with the same awareness. With a third-party provider such as Amazon Bedrock, or with no Anthropic credentials configured, the report is written to a local archive instead.

His team lead, who would rather nobody send conversations this way, can opt out with an environment variable:

```bash
export DISABLE_FEEDBACK_COMMAND=1
```